**Zoom accounts that still have older embed behavior**

An account that still shows older embed behavior calls for version-gated integration code, meaning code that branches according to version. This advice for Zoom Contact Center integrations comes from the partner-built Zoom plugin for Claude, in the anthropics/knowledge-work-plugins repository. Its Contact Center versioning notes give the advice while also identifying the direction the docs are taking, which is Smart Embed v3.